Everything on the audit list came back clean for a crossword-clue generator on the Claude API. The eval's cases are right, its harness (the scaffolding that runs them) works, cost and latency are measured correctly, and the grader scores properly. The developer concludes that it can now choose between her two candidate prompts.

One question remains. An eval can be correct on task design, harness design, metrics and grading and still be useless for a decision, because it lacks the resolution to see the effect. She checks this by computing the noise floor from the baseline run, roughly `1/sqrt(n·R)` for a pass-rate with n cases and R reps (repeated runs). She sets it beside the headroom (ceiling minus baseline) and the smallest improvement she would ship on. A noise floor above either one means the eval is too coarse for this choice.